Before lunch, a developer at an event-ticketing firm wants a quick answer: would another Claude model draft refund replies sooner? The tempting test is to change the model name in the existing request and start a stopwatch. Moving between models on the Claude API is a migration, though, and the candidate has breaking changes, meaning differences that the request code must be adapted to. Timing it unadapted measures something other than what would ship. The developer should first apply that model's breaking changes in a test runner or behind a feature flag, leaving production untouched, and then time the candidate on the eval in seconds per completed task. Each candidate needs its own set of changes. The full migration of the codebase is done only for the model the team then decides to move to.